**Keeping Claude Code's file edits inside the working directories**

A user who wants Claude Code's Write, Edit and NotebookEdit tools to turn down any path beyond the working directories has a dedicated setting for it. The block is not tied to one permission mode: it covers all of them. Claude Code 2.1.314 is the release that introduced this control, and its name, under `permissions`, is:

```
permissions.blockWritesOutsideWorkingDirectories
```